Every team at a regional airline wants something different from Claude in Slack. Maintenance planners want short, technical replies, crew schedulers want a different model, and one social channel wants Claude switched off. The developer who handles these requests has been opening channels one by one in claude.ai.

These requests all concern Claude Tag settings, which decide whether Claude is on in Slack and how it behaves, including its instructions and its model. The Claude Tag API changes those settings on Slack channels and on workspaces, so the developer can fit Claude to each team from code instead of editing every channel by hand. A request names the channel or workspace and carries the settings to change.

The Claude Tag API is in beta and is open only to Claude Enterprise organizations. Calls need an Enterprise Admin API key.